When the Claude API rejects a request from a PHP sheet-music shop, the developer wants to save the raw error text before the app shows its "try again" screen.

Middleware in the Anthropic PHP SDK, code that runs around each HTTP request, sees the failure first. Its `$next` closure returns a response for every HTTP status, 4xx and 5xx included. The SDK throws its typed exceptions only after the whole chain has returned, so the middleware may inspect that response or replace it.

Reading the body carries an obligation. The middleware must rewind the body afterwards, or return `$response->withBody(...)` with a new body, so that the SDK can still decode it. A streaming body can't be rewound, so the middleware has to pass it through unread. The shop's hook should therefore read bodies only on non-streaming responses.